**Q: Our Claude Enterprise org has a $10,000 cap on usage credits. After we move from Standard/Premium seats to usage-based ones, it still only counts the credits, correct?**

The cap survives, but its scope widens. An org-level spend limit on usage credits carries over through the Claude Enterprise seat migration and then applies to all consumption, not only usage credits. Your $10,000 would therefore have to cover everything the organization uses. For that reason you may want to increase it before the migration, especially if it was set low. Treat the org-level limit as a hard ceiling, because all users lose access when it is hit.